Two weeks into his first analyst role, a junior risk analyst is looking at supplier data with Claude when he realizes that he does not understand how a product feature works. The product is Bitsight. He wants the vendor's own guidance, and he would prefer to keep his place in the conversation.

The Bitsight MCP server, available through the Bitsight plugin in the Claude marketplace, covers this case. One of its key capabilities is searching the Bitsight Knowledge Base for product guidance without leaving the conversation. Its tool list includes `search_kb`.

He asks his product question in plain language in the same Claude conversation and requests a search of the Bitsight Knowledge Base. Because the same server also reads Bitsight data such as ratings and findings, he can look for guidance and look at data in one place.